# Code review: classifying RBAC Roles in Python

A pull request adds a Python function that processes role objects parsed from the JSON of `GET /v1/organizations/rbac_roles`, the List RBAC Roles endpoint in the Claude API's beta organization API (Claude Enterprise organizations only). The function is meant to record which roles administrators can edit.

```python
def index_roles(roles):
    index = {}
    for role in roles:
        editable = role["source"]["type"] != "built_in"
        index[role["display_name"]] = editable
    return index
```

**Comment 1: the dictionary key can drift.** This code keys on `display_name`. For a built-in role, that value is Anthropic's name for the access the role grants, and Anthropic may change it. A saved index would then stop matching. Key on `id`, a value such as `rbac_role_016J8xVtKpDq3Wy9ZmN2hR4s`, and keep the name only as a label.

**Comment 2: "not built-in" is being read as "custom".** The `source` object's `type` has two defined values. `built_in` marks a role that Anthropic provisions and that the organization's administrators can neither change nor delete. `custom` marks a role that those administrators can change and delete. More values may be added, and the `!=` test would mark any new kind of role as editable without grounds. Compare against each known value and report anything else as unknown.

The revised version addresses both points:

```python
def index_roles(roles):
    index = {}
    for role in roles:
        kind = role["source"]["type"]
        if kind == "custom":
            editable = True
        elif kind == "built_in":
            editable = False
        else:
            editable = None  # unrecognized source type
        index[role["id"]] = {
            "label": role["display_name"],
            "editable": editable,
        }
    return index
```